A loan reviewer is working in a workbook with many tabs. Claude tells him that a covenant calculation is the problem, and he begins flipping through sheets and scrolling to locate the cell it mentioned.

Claude for Excel saves that search. When it flags a cell reference in its sidebar, such as `FCCR!D14` (cell D14 on the fixed charge coverage sheet), he can click the reference and Excel jumps straight to that cell.

The jump is a chance to verify. Before agreeing to any change, he should check the formula in the cell and the inputs feeding it. In the Acme Manufacturing example, that cell showed coverage of 1.18x against a 1.20x minimum, driven by a new equipment lease that put rent into fixed charges.